**Q: My scanned unit pages are all in one folder on my laptop. How do I get them into a Claude project?**

You have two ways. The first is to drag the files into the project, where they stay with the project's files. The second applies if you use the Claude desktop app: you can point the project at the folder itself, and Claude reads the files from your computer. For a teacher with a unit's worth of textbook pages, either method makes the pages available to the project, so they don't have to be attached again in every new conversation.